**What drives Claude in Slack spend**

Spend on Claude Tag, which is Claude in Slack, can be sorted by how the activity arose. Direct messages count as `dm`, and being addressed by a person in a channel or thread counts as `engaged`. Unprompted responses are `proactive`, scheduled routines are `scheduled`, and watching a channel on request is `monitoring`. The list may grow, and usage from outside Claude Tag reads null. The dimension is `claude_tag_category`, filled only when requested from the Claude API's beta Get Cost By Dimension endpoint:

```http
GET /v1/organizations/analytics/cost?starting_at=2026-09-01T00:00:00Z&group_by[]=claude_tag_category
anthropic-beta: analytics-usage-cost-2026-08-24
```